**Deciding who qualifies for a temporary raise**

Who should get a higher cap when something breaks? A Claude Enterprise member can qualify by meeting two example conditions: there is an incident ID that is currently live, and the member is assigned to it. Someone citing a closed incident, or one they aren't on, would fail that check, and the tooling wouldn't raise their cap through the Spend Limits API. Applying conditions like these is what it means to gate the raise on your incident management system.